**A strict validator and an "overwrite?" prompt**

Oliver is adding uploads to a real-estate connector so agents can send floor plans from Claude. Two problems come up. His schema validator throws an error on an unknown keyword in the new tool. He also planned to pause the tool and ask the agent whether to replace an existing plan.

Both touch design rules of the experimental MCP extension `io.modelcontextprotocol/files`, used on MCP revision 2026-07-28 by connectors added from the Connectors Directory. The unknown keyword is `x-mcp-file`, which marks the argument that takes a user's file. The server should still check each call's arguments in its own code, so Oliver needs a validator that accepts `x-mcp-file` instead of dropping validation.

The prompt has to go. A tool that moves a file shouldn't return an input request, which is a question to the user. Claude refuses an upload request that also asks for other input through `inputRequests`.